# Questions and answers: several editors commenting on one Claude Code artifact

On Team and Enterprise plans, an artifact (a page Claude Code publishes to claude.ai) can have editors besides its owner. These answers cover how their comments interact with your Claude Code session. Comments reach a session unprompted through a comment watch, which requires Claude Code v2.1.228 or later.

**Who can send a comment to Claude?**
Only people who can edit the artifact. They do it by selecting the **Send to Claude** checkbox on a comment or by mentioning `@claude`, and either action activates the thread.

**Does a co-editor's comment reach my session?**
It can. When another editor sends Claude a comment, a session on your computer can receive it, and Claude can read the thread without a request from you.

**Will Claude in my session answer that editor?**
Not until you take part. Claude can answer in that thread once you've sent your own comment to Claude there.

**Whose name appears on the reply?**
Yours. Readers of the thread see replies from your session as `Claude · via <your name>`.

**Is there a cap on what other editors can send?**
Yes. After other editors reach 60 comments or thread activations on one artifact within an hour, Claude skips their new comments on that artifact. The skipping lasts until that hour's comments age out.

**What happens to threads nobody sent to Claude?**
Claude can't reply to or resolve them. They remain open until a person resolves them on the page.